Before retiring an agent in Managed Agents (beta), confirm that nothing still needs to start sessions from it or edit it. After retirement the agent is read-only and off limits to new sessions, and the step cannot be rolled back. There is also no alternative route, as agents cannot be deleted. The operation with these effects is archive, exposed as `POST /v1/agents/{agent_id}/archive`, and it has no unarchive counterpart.